An esports league runs self-hosted Claude Managed Agents 0.17.0 on Kubernetes under Argo CD, still with the public sample server API key. Upgrades from 0.17.0 or earlier won't start with it.

Turn off automated sync until everything runs again and Argo CD's source matches what you deployed. Then:

1. Stop clients and your own workers. Wait 1 minute longer than `sandbox.idleTimeout` so that sandboxes save memory store files (default 6 minutes; 31 on 0.15.0 or earlier).
2. Generate a key with `openssl rand -hex 32`.
3. Set `CMA_SERVER__API_KEY` in the `cma-server-keys` Secret (`cma-onprem-server` with earlier names). Change nothing else, because it also holds the encryption key.
4. Save the logs, which the restart erases:

```bash
kubectl -n cma-server logs -l anthropic.com/role=server --prefix --tail=-1 > incident.log
```

5. Scale the server's Deployment to zero, then back up once its pods are gone.
6. Give clients the key, then start them and your workers.